A successful install followed by sandboxes that can't resolve hostnames is a known outcome on a new GKE Standard cluster with the default setup. It happens with the `cma-sandboxes` Helm chart for Claude Managed Agents (beta) when a DNS-related value is missing, one that Autopilot clusters require as well. Check how the cluster handles DNS, then add the matching top-level `gke` setting to `cma-values.yaml`.